**I don't want to scroll back hunting for an old Claude reply. Is there a command that gets me to the channel settings?**

Send this message in the Slack channel you want to configure:

```text
@Claude !configure
```

Claude Tag (Claude in Slack) answers with a link to that channel's Configure page, where you tailor how Claude behaves there. It is the same page you would reach through the **Configure** link in the footer of any Claude reply in the channel, so the two routes are interchangeable. The link leads to claude.ai. Editing requires being signed in to your Claude organization, and the page may be read-only for members if an admin has restricted editing.